`onLayoutNotification` and `onWindowMsgNotification` are two callbacks of `ICustomizedVideoContainerEvent`, a Custom UI interface in the Zoom Windows Meeting SDK. As the partner-built Zoom plugin's guide describes them, `onLayoutNotification` signals that the video container was resized, and it is where the app recomputes element positions and lays out its video elements again. `onWindowMsgNotification` forwards window messages for mouse and keyboard input from the SDK's child HWND.

```cpp
void onLayoutNotification(RECT wnd_client_rect) override;
void onWindowMsgNotification(UINT uMsg, WPARAM wParam, LPARAM lParam) override;
```